# Code review: fetching page two of a cost report on Claude Platform on AWS

A teammate submitted a shell function that fetches later pages from Get Cost By Dimension (`GET /v1/organizations/analytics/cost`, in beta). The first request used `starting_at=2026-09-01T00:00:00Z` and `group_by[]=model`. For the following pages, the draft sent only `page=$CURSOR` and retried the same cursor on any failure.

**Comment 1: resend the original parameters.** The `next_page` value is an opaque cursor that goes in `page`, and the other query parameters must stay unchanged. The corrected call is:

```bash
curl -G https://aws-external-anthropic.$AWS_REGION.api.aws/v1/organizations/analytics/cost \
    -H 'anthropic-version: 2026-10-21' \
    -H 'anthropic-beta: analytics-usage-cost-2026-08-24' \
    --aws-sigv4 "aws:amz:$AWS_REGION:aws-external-anthropic" \
    --user "$AWS_ACCESS_KEY_ID:$AWS_SECRET_ACCESS_KEY" \
    -H "x-amz-security-token: $AWS_SESSION_TOKEN" \
    -H "anthropic-workspace-id: $ANTHROPIC_AWS_WORKSPACE_ID" \
    -d 'starting_at=2026-09-01T00:00:00Z' \
    -d 'group_by[]=model' \
    -d "page=$CURSOR"
```

**Comment 2: the authentication is right.** On AWS the request goes to the regional `aws-external-anthropic` host and is signed with SigV4. The access key pair goes in `--user`, the session token in `x-amz-security-token`, and the workspace in `anthropic-workspace-id`.

**Comment 3: add a stopping condition.** A 200 body has four top-level fields: `data`, `data_refreshed_at`, `has_more` and `next_page`. Append the rows in `data`, then check `has_more`. Once it is false, `next_page` is null and there is nothing left to pass.

**Comment 4: treat HTTP 410 separately.** Retrying the same cursor is the wrong response to this status. A cursor can expire after the data behind the report refreshes, the endpoint then answers 410, and pagination has to begin again at the first page. The function should clear the rows gathered so far before it restarts, so that none are counted twice.